**Two Claude offerings on Google Cloud: any difference for languages?**

*So it turns out there's an "Anthropic managed" and a "Google managed" flavor of Claude on Google Cloud. I'm building something for Indonesian and Korean speakers. Does it matter which one we're on?*

It matters if you plan to use Managed Agents. Claude Models on Google Cloud (Anthropic managed) lists multilingual support for both the Messages API and Managed Agents. Claude Models on Google Cloud (Google managed) lists it for the Messages API only.

When your app calls just the Messages API, either offering works: multilingual support is available for all models on both, and it's always on. When the design includes Managed Agents, the Anthropic managed offering is the Google Cloud option that lists it.